**Q: What did testers say about Gambit Robotics' cooking device?**

After six months of testing across multiple prototypes, the most consistent user feedback was that Gambit's real-time, recipe-specific guidance is what sets it apart. That finding comes from Anthropic's case study on Gambit Robotics, whose kitchen device is powered by Claude. The system adapts as people cook, whether they move faster, slower or out of order. The case study adds that personalization combined with long-running context, meaning the whole cooking session stays in view, becomes a powerful engine for adaptive cooking guidance.